The command-development skill in the plugin-dev plugin describes three patterns for Claude Code plugin commands, all built on `${CLAUDE_PLUGIN_ROOT}`, the plugin's absolute path. The configuration-based pattern loads a config chosen by argument, `@${CLAUDE_PLUGIN_ROOT}/config/$1-deploy.json`. The template-based pattern loads `@${CLAUDE_PLUGIN_ROOT}/templates/docs.md` and generates documentation following its structure. The multi-script pattern runs three scripts inline and reports workflow status:

```markdown
Build: !`bash ${CLAUDE_PLUGIN_ROOT}/scripts/build.sh`
Test: !`bash ${CLAUDE_PLUGIN_ROOT}/scripts/test.sh`
Package: !`bash ${CLAUDE_PLUGIN_ROOT}/scripts/package.sh`
```

Detailed patterns are in `references/plugin-features-reference.md`.